A `SKILL.md` file, the file that defines a Claude Code skill, opens with YAML frontmatter placed between two `---` lines. The frontmatter holds the skill's `name` and `description`:

```yaml
---
name: pr-review
description: Reviews pull requests for code quality. Use when reviewing PRs or checking code changes.
---
```

Everything below the closing `---` is the actual instruction text: a review checklist, formatting preferences, or anything else Claude needs to know for that task.